`BetaManagedAgentsWebFetchToolConfigParams` and `BetaManagedAgentsWebSearchToolConfigParams` configure the two web tools of a Managed Agents (beta) agent in the C# SDK. Placing each in the agent toolset's `Configs` with `Enabled = false` turns web fetch and web search off. Enable them only for jobs that need the web.

```csharp
var toolset = new BetaManagedAgentsAgentToolset20260401Params
{
    Configs =
    [
        new BetaManagedAgentsWebFetchToolConfigParams { Enabled = false },
        new BetaManagedAgentsWebSearchToolConfigParams { Enabled = false },
    ],
};
```